The listing for the PDF.net plugin in the Claude marketplace makes its case by stating that "Working with PDFs can be slow." It gives four reasons: people convert to Word in order to edit, switch tools in order to merge, pay extra to translate, and dig through folders to find a file. The listing's answer is that "pdf.net puts all of it in one chat."